The ToolUniverse MCP integration connects Claude to a library of 600+ vetted scientific tools. With that library, Claude can explore large hypothesis spaces, compare hypotheses that compete with one another, and iterate through fast-to-slow cycles of analysis. The integration uses the open standard MCP and is offered as a desktop extension in the Claude Desktop App.